Ingrid reviews tooling changes for a small team that builds billing software. A colleague proposes switching Claude Code to a mode with shorter or more instructive replies, and she worries that doing so would throw away whatever makes Claude handle coding tasks properly.

With the built-in output styles, nothing is thrown away. An output style is a set of instructions for Claude's role, tone, and response format across a session. Claude Code starts in the Default style, its standard instructions for completing software engineering tasks. Each of the four other built-in styles (Proactive, Concise, Explanatory, and Learning) keeps those instructions and adds its own on top.

Concise, for instance, trims the wording while Claude does the engineering work as thoroughly as in Default, and Explanatory does the task as Default would, with added explanations. Her colleague can switch by running `/config` and selecting **Output style**.